**Q: Can I filter every Claude for M365 span by session or user, or do I have to walk up to the root span?**

Four OpenTelemetry span types can be filtered on their own: `agent.query`, `agent.stream`, `agent.tool_execution`, and `agent.compaction`. Each carries `agent.surface` (`sheet`, `doc`, `slide`, or `mail`), `agent.vendor`, and `session.id`. With a Claude account or Claude for Government sign-in, these four also carry `user.email`, `user.bucket`, `user.account_uuid`, and `organization.id`.

The exception is `agent.subagent_stream`, the span for a model call that a tool makes. It carries none of these attributes. It is usually a child of the requesting tool's `agent.tool_execution` span, which does carry `session.id`.